**Q: If I understand the self-hosted Agent Proxy for Claude Code correctly, it asks Anthropic about each request and only attaches our credentials when the request is allowed. Have I got that right?**

Yes, that is how it works. For every request that passes through it, the self-hosted Agent Proxy for Claude Code performs a check with Anthropic's servers, and allowed requests get your organization's credentials added by the proxy. Because the proxy supplies the credentials, the Claude Code sessions on your self-hosted runners can use your internal APIs and tools without being given your services' credentials. The proxy, announced in beta on December 18, 2026, is a Linux program that runs in your network between those sessions and the services that they call.